Intake is finished, and a privacy counsel at a software company now has to answer a customer who asked for deletion, knowing some records must stay. The compliance-check skill in Anthropic's Legal Productivity Plugin gives six steps for responding to a data subject request, a person's request about their own data. Gather all of the requester's personal data across systems. Apply any exemptions and document the basis. Prepare a response that fulfills the request or explains why it cannot be fulfilled, in whole or part. If denying any part, cite the specific legal basis. Inform the requester of their right to lodge a complaint with the supervisory authority. Finally, document the response and retain records of both request and response. His partial refusal thus needs a cited legal basis and the complaint notice, and qualified legal professionals should review it.